**Can I switch my external key's data residency to another geography?**

*I thought I could pick from several regions when updating an external key config. Which values are allowed?*

There is only one supported value. In the Claude API's Update External Key endpoint (`POST /v1/organizations/external_keys/{external_key_id}`), the `geo` body parameter sets the data residency geo, and only `"us"` is supported. The parameter is optional and nullable, and leaving it out keeps the current value. It is also subject to a lock: once any workspace references the external key config, `geo` can no longer be changed. A body that sets it looks like this:

```json
{"geo": "us"}
```